# How to run QA on a template-based deck with Anthropic's pptx skill

The pptx skill in Anthropic's anthropics/skills repository gives Claude instructions and scripts for PowerPoint files. It requires three kinds of quality assurance (QA): content, file and visual. These steps apply to `output.pptx` built from a template named `src.pptx`, with script paths relative to the skill's directory.

**1. Read the content.** Extract the text and look for missing content, typos and wrong order.

```bash
python scripts/slide_text.py output.pptx
```

**2. Search for leftover placeholder text.** Anything this command returns must be fixed before declaring success.

```bash
python scripts/slide_text.py output.pptx | grep -iE "\bx{3,}\b|lorem|ipsum|\bTODO|\[insert|this.*(page|slide).*layout"
```

**3. Validate the file against the template.**

```bash
python scripts/office/validate.py output.pptx --original src.pptx
```

Always pass `--original` for a template-derived deck. A template may contain parts that the XSD (the XML schema) rejects, so a bare run can report failures you never caused, and a genuine regression can hide among them. The flag baselines the schema and slide checks against the template. The structural checks on relationships, content types and charts ignore the flag and report inherited problems either way.

**4. Check deleted animations.** A pass does not prove the file is valid, because `validate.py` misses some things that PowerPoint repairs, such as a chart element repeated past its limit. If you deleted an animated shape from a template slide, delete that slide's `<p:timing>` element as well. The slide's animations go with it. Leaving the element in place makes PowerPoint offer to repair the deck.

**5. Inspect the slides as images.** The first render usually has a few real issues, such as overlaps, overflow or misalignment. Fix them, re-render only the slides you changed, and stop.